Responsible design and decision making have their own loop in Claude Academy's Teaching AI Fluency course. An instructor who wants students to design and decide responsibly helps them leverage that loop, which is distinct from the Description-Discernment loop and its moment-to-moment conversational craft. The loop meant for this purpose is called the Delegation-Diligence loop.